`developer` and `user` are two roles on a self-hosted Claude Managed Agents server that carry the same limited scope in the Files API, a preview feature there. A person holding either role reaches two groups of files: uploads that the person made, and files belonging to sessions that the person can read. Anything else is out of reach. Administrators and the server API key are different, since they reach every file.